**Our self-hosted Claude Code runners will sit behind the Agent Proxy. I assume calls to api.anthropic.com need no extra certificates. Right?**

No, that traffic is included. With the self-hosted Agent Proxy (in public beta), the runner and every session on it, git included, must trust two certificate authorities (CAs) created for the proxy: the interception CA and the serving CA. The requirement covers calls to `api.anthropic.com` as well as other hosts.

One setup changes the pair. When a TLS terminator stands in front of the proxy, the CA that signs the terminator's certificate takes the place of the serving CA. Runners then trust the interception CA plus that signing CA.